**Q: We're watching costs. I figure turning Opus 4.7 down to medium or low effort leaves it worse than Opus 4.6 on the same setting. True?**

Not according to Anthropic. Its April 16, 2026 guidance says Claude Opus 4.7 at the `medium` and `low` effort levels still outperforms Opus 4.6 running at the same level, sometimes with fewer tokens. The caveat is that Opus 4.7 is less capable on harder tasks at those levels than it would be at higher ones, so Anthropic positions them for cost-sensitive, latency-sensitive or tightly scoped work. There is also `high`, which balances intelligence and cost. Anthropic suggests `high` if you run concurrent sessions or want to spend less without a large quality drop.